# Lookup guide: which field of a Bedrock agent response answers your question?

The example response of Get Agent (Amazon Bedrock), a beta Claude API endpoint for Managed Agents, contains three filled-in Amazon Resource Names (ARNs), each under a different key. Choose the field by the question you have.

**Who created this agent?** Read `created_by`. The example identifies the creator as an AWS IAM role with the type `role_actor`, the `arn` `arn:aws:iam::111122223333:role/ExampleRole` and the `role_id` `AROAEXAMPLEID`.

**What is the agent's execution identity?** Read `execution_identity`. It is also an IAM role, but its type is `aws_role` and its ARN is under `role_arn`: `arn:aws:iam::111122223333:role/ExampleAgentRole`. Code that looks for `arn` here, as it would in `created_by`, is using the wrong key.

**Which gateway stands behind an MCP server?** Look in `mcp_servers`, the list of the agent's Model Context Protocol servers. The example entry has the type `aws_agentcore_gateway`, the `name` `example-mcp` and the `gateway_arn` `arn:aws:bedrock-agentcore:us-east-1:111122223333:gateway/example-gateway-a1b2c3d4e5`.

**Which toolset belongs to that server?** Search `tools` for an entry of type `mcp_toolset` whose `mcp_server_name` equals the server's `name`. In the example both read `example-mcp`. The link is made by name, and the toolset entry does not repeat the gateway ARN.

**What are a toolset's default settings?** Open its `default_config`. The example has two toolsets, `agent_toolset_20260401` and `mcp_toolset`, and each one shows a `configs` array beside this default:

```json
"default_config": {
  "enabled": true,
  "permission_policy": {"type": "always_ask"}
}
```